Mei maintains a build pipeline and wants Claude Code to run in a CI job against her company's Google Cloud project. No person is present to click through an interactive login.

For CI or a scripted rollout, Claude Code can be set up for Google Cloud's Agent Platform (the Google managed service, formerly Vertex AI) without the wizard. Three environment variables do it, set in the shell where `claude` starts:

```bash
export CLAUDE_CODE_USE_VERTEX=1
export CLOUD_ML_REGION=global
export ANTHROPIC_VERTEX_PROJECT_ID=YOUR-PROJECT-ID
```

She replaces `YOUR-PROJECT-ID` with her Google Cloud project ID. The project must already have the Agent Platform API on and a Claude model enabled, and the calling identity needs a role such as `roles/aiplatform.user`. To test the script, she starts `claude` from it and runs `/status`. If the output has no API provider line, the variables aren't reaching the process.